**Late result: first message, ahead of text**

A late result is what your code sends once an async tool call, possibly one that ran for minutes, has its outcome. On a Claude Messages API message thread (beta header `message-threads-2026-08-12`), it has one permitted spot in a continue request, the request with `"thread": {"type": "continue", ...}` that carries only new messages. That spot is the first entry of `messages`. If the same message also contains text, the late result precedes it. Even a correctly placed late result can draw a 404 `thread_not_found`, which calls for a replay.